Tom administers Claude for Government for a county whose staff show up in two ways. Some simply sign in one morning, while others are pushed ahead of time from the county directory. He wonders why he sees two lists of placement instructions.

Claude for Government keeps a separate list of routing rules, which decide the organization a person joins, for each way of arriving. Sign-in rules run each time a person signs in. Provisioning rules run when the directory creates or updates someone through SCIM, the protocol that identity providers use to push users and groups, and they match on synced directory groups.

Tom uses provisioning rules for the staff his directory sends and sign-in rules to cover those it has never sent. When he edits a provisioning rule, the change takes effect after he saves it. He doesn't have to wait for the next directory sync.